**Attributes of `claude_code.api_retries_exhausted`**

Claude Code's `claude_code.api_retries_exhausted` OpenTelemetry event, logged when an API request fails after more than one attempt, includes these attributes:

* `model`: the model used
* `error`: the final error message
* `status_code`: the HTTP status code as a number, absent for non-HTTP errors
* `total_attempts`: the total number of attempts made
* `total_retry_duration_ms`: total wall-clock time across all attempts
* `speed`: `"fast"` or `"normal"`